Bram rolled out a script to every developer's laptop that stops Claude from running a risky deployment command. It works on local projects. When a developer has Claude work on the shared Linux server from the desktop app, the command goes straight through.

His script is a Claude Code hook, deployed through managed settings on users' computers. A Claude Desktop SSH session runs Claude Code on the remote machine, and Claude Code in that session reads the remote machine's managed settings. Hook policy for SSH sessions therefore belongs in managed settings on the server, not on the laptops.

Bram should deploy the policy on each remote machine. If the server has no managed settings file or MDM (mobile device management) policy yet, he also sets `parentSettingsBehavior` to `"merge"` in the new settings, because otherwise limits from Claude Desktop's own policies can stop applying in Claude Code.